Claude Fable 5 at `low` effort matched an orchestrator with a Claude Sonnet 5 worker on DeepWideSearch at 29% lower cost. Effort is the Claude Platform setting that trades cost for intelligence, and an orchestrator is a model that delegates work to a worker model. DeepWideSearch has 220 questions that combine many-row collection with multi-hop retrieval, and Anthropic ran each configuration 3 times. At `low`, Fable 5 took 4.5 minutes per problem, compared with 7.9 minutes at the default effort.